**Checking database capacity before scaling Claude apps gateway on Cloud Run**

Eight instances at up to five connections apiece come to as many as 40 Postgres connections, and a rolling update brings up extra instances on top of those eight. That is the arithmetic to run for the Google Cloud example of Claude apps gateway, which deploys with `--max-instances=8`, against whatever connections the database has left for the gateway. The per-instance figure of five is the default for the gateway's `store.max_connections` setting.